"Where is `organization.members`?" asks a new developer at a property-maintenance app. Her task is to print everyone in the company's Anthropic account, then everyone in the workspace used for tenant-request triage, and she expected the same word in both places.

The Claude Platform Admin API uses a different name at each level. Organization members are `users`: the path is `/v1/organizations/users`, and the Python accessor `client.beta.organization.users` has `list`, `update` and `remove`. Workspace members are `members`: the path is `/v1/organizations/workspaces/{id}/members`, and `client.beta.organization.workspaces.members` has `add`, `list`, `update` and `remove`.

```python
for user in client.beta.organization.users.list(limit=10):
    print(user)
```

Here `limit` is the page size, and the iterator fetches further pages. Only the workspace accessor has `add`. Invitations to the organization are a separate resource, `client.beta.organization.invites`.